`awsRegion:` and `region:` both set a region in the Anthropic PHP SDK, but they belong to different cloud clients. `awsRegion:` goes to the constructor of `MantleClient`, the Amazon Bedrock client. `region:` goes to `Vertex\Client::fromEnvironment()` for Google Vertex AI, together with `projectId:`.

```php
use Anthropic\Bedrock\MantleClient;
use Anthropic\Vertex;

$bedrock = new MantleClient(awsRegion: 'us-east-1');

$vertex = Vertex\Client::fromEnvironment(
    region: 'global',
    projectId: 'my-project-id',
);
```